**Q: We maintain admin scripts in TypeScript, Java and Rust. Can they all share one approach for finding out why an External Storage call was rejected?**

They all want the same field, but Rust reaches it differently. An External Storage is Anthropic's record of your bucket in Enterprise Frontier Safeguards (EFS, in beta). When the Admin API refuses a request about one, the reason is in `error.details.error_code` in the response body.

The TypeScript and Java SDKs, like Python, C#, Go, PHP and Ruby, fail with an error whose text holds the whole body, so look for the code there. The Rust SDK leaves the body out of the error's text. In Rust, call `error_code()` on the API error.